**`path couldn't be checked` before v2.1.265**

The `path couldn't be checked` error tells you the operating system returned something other than "not found" for a plugin path. Claude Code versions before v2.1.265 handled one case of this silently: if a default component folder, such as `skills/`, couldn't be checked, Claude Code treated it as absent. The plugin loaded without that component, and no error was shown.